Theo coordinates events and has turned on a dozen add-ons in claude.ai. He wonders whether Claude wades through all of them before each reply, and why the one he labeled only "helper" never seems to come up when he asks for a seating chart.

Both questions come down to how Claude handles skills, which are directories of instructions, scripts, and resources. Claude doesn't read each skill in full when a conversation begins. At first it sees only every skill's name and one-line description. When a request matches a description, Claude reads that skill's `SKILL.md` instructions. Scripts or reference files are opened later, only if those instructions point to them. Because the description is what Claude sees before using a skill, a vague one gives it little to match, and Theo's seating-chart skill needs a description that says what task it handles.